Priya leads a small team building a browser-based tutoring app on Zoom video. Before she divides the work, she wants a map of everything beyond camera and microphone: messaging, recording, captions, streaming and splitting a class into groups.

The Zoom Video SDK for Web API reference provides that map. It belongs to the video-sdk skill of the partner-built Zoom plugin in the anthropics/knowledge-work-plugins repository. The reference describes a hierarchy in which the `ZoomVideo` module yields a singleton `VideoClient`, and below that client sit the media `Stream` and the feature clients. Six feature clients are listed at Level 2: `ChatClient`, `CommandChannel`, `RecordingClient`, `LiveTranscriptionClient`, `LiveStreamClient` and `SubsessionClient`.

Return types are nearly uniform, which simplifies her planning. Every listed method on these six clients returns `ExecutedResult`, with a single exception: `SubsessionClient.getSubsessionList()` returns `Subsession[]`, an array of subsessions.